A product designer joins an 80-message Slack debate about a checkout redesign and mentions `@Claude` near the end, asking for a decision summary. The summary misses a constraint agreed on early in the thread and ignores the build bot's posts.

This is how Claude Tag, Claude working in Slack, reads conversation context. A session reads its own thread and its channel. When `@Claude` is mentioned partway into an existing thread, though, it receives a window of the thread's messages instead of the whole thread, and replies from other bots are filtered out.

In a long thread, the fix is to restate anything critical in the message itself:

```
@Claude summarize the decision. Key constraint from earlier: guest checkout must stay a single page.
```

Details that only another bot posted need restating too, since those replies are filtered out.